**Reviewing SIEM rule coverage: the page toggle**

*Our coverage sheet lists "Security posture page turned off" as caught by a detection rule on the Activity Feed. Can I leave that marked as covered?*

Remove the mark. The Compliance API's Activity Feed does not record each time the Security posture page is turned off or on. A detection rule in your security information and event management (SIEM) system works from the activities it receives, so you cannot rely on it to catch the toggle in either direction.

The `org_security_control_attestation_updated` type is about attestations being recorded, changed, saved again, cleared, or ended automatically. A rule that never fires does not show that the page stayed on.